When a plugin is missing from Claude Code's marketplace views and can be neither installed nor enabled, one possible cause is an organization policy block. That treatment of blocked plugins arrived on March 26, 2026 in Claude Code 2.1.85, which closed off installing and enabling them and removed them from view. The policy in question lives in `managed-settings.json`.